An engineer working on a pharmacy refill assistant has an idea: generate the tool definition for each request, listing the current patient's own prescriptions as the only allowed values. Everything travels in one API request, he reasons, so it should all be handled alike.

That assumption is wrong for strict tool use, the Claude Platform feature enabled by `strict: true` on a tool definition. The API compiles the tool's `input_schema` into a grammar and caches compiled schemas separately from message content. Those cached schemas do not receive the same protections for protected health information (PHI) as prompts and responses do. This separate handling is the reason PHI must stay out of the schema, even though the feature is HIPAA eligible.

His fix is to declare the medication parameter as a plain `{"type": "string"}` and to put the patient's prescription list in the prompt.